The `rbac_group_id` filter on Get Activity Summaries (`GET /v1/organizations/analytics/summaries`, a beta Claude API endpoint) accepts a group identifier in two forms. One is the tagged id, which looks like `rbac_group_...` and is the form emitted in responses and by the spend-limits API. The other is a bare group UUID. Either goes in place of `{id}` in `filter[]=rbac_group_id:{id}`. Calling the endpoint takes a Claude Enterprise plan and a `read:analytics` API key.